# Worked Example: An Organization Inventory in Go

An administrator wants a small program, built on the Anthropic Go SDK (`anthropic-sdk-go`), that fetches the organization's information, lists its API keys, lists its external keys and validates one external key. API keys and external keys are separate resources, found under /v1/organizations/api_keys and /v1/organizations/external_keys.

```go
// client, ctx and externalKeyID are set up earlier.
var apiQuery anthropic.OrganizationAPIKeyListParams
var extQuery anthropic.OrganizationExternalKeyListParams

org, err := client.Organization.Get(ctx)
apiKeys, err := client.Organization.APIKeys.List(ctx, apiQuery)
extKeys, err := client.Organization.ExternalKeys.List(ctx, extQuery)
check, err := client.Organization.ExternalKeys.Validate(ctx, externalKeyID)
```

Error checks are omitted for brevity. The opening call needs nothing beyond the context, since its path, GET /v1/organizations/me, holds no ID. It produces `*anthropic.OrganizationInfo`.

Next come the two GET listings. `apiKeys` is a `*pagination.Page[anthropic.APIKey]`, and `extKeys` is a `*pagination.PageCursor[anthropic.ExternalKey]`.

Validation is a POST to /v1/organizations/external_keys/{external_key_id}/validate. It takes only the context and the key's ID, and `check` has the type `*anthropic.OrganizationExternalKeyValidateResponse`.

Suppose the administrator later asks the program to add keys as well. For external keys, `client.Organization.ExternalKeys.New(ctx, body)` accepts an `anthropic.OrganizationExternalKeyNewParams`, sends POST /v1/organizations/external_keys and returns `*anthropic.ExternalKey`. For API keys, no matching method exists on `client.Organization.APIKeys`. That service consists of `List`, `Get(ctx, apiKeyID)` and `Update(ctx, apiKeyID, body)`, with neither `New` nor `Delete`. `Get` uses GET and `Update` uses POST on /v1/organizations/api_keys/{api_key_id}. The update body is an `anthropic.OrganizationAPIKeyUpdateParams`, and each of the two returns `*anthropic.APIKey`.